Mei runs operations for a logistics team that wants Claude Tag sessions to query their shipment-tracking service. Her first idea was to paste the service's access token into the session's instructions, but she dislikes letting the session hold the token.

A Claude Tag Bundle credential covers this case. It is a secret that a Bundle keeps for an outside service. When a session sends a request to that service, Claude Tag adds the secret to the request, and the session itself is never given it. In the beta Claude Tag organization API of the Claude API, a credential appears as a `BetaClaudeTagBundleCredential` object. Mei can read one with `GET /v1/organizations/claude_tag/bundles/{bundle_id}/credentials/{credential_id}`, which also returns no secret.